**Checking for a newer eligibility list version (Claude API beta)**

To find out whether an eligibility list has changed since the copy it holds, a platform sends `limit=1` and compares the `id` in the result with the `id` of its own version. This works because versions come back newest first, for whichever list `policy` names.

```
GET /v1/user_profiles/eligibility_lists
```

Platforms without Anthropic's approval for this cannot make the call. In the Claude API beta it is named List Eligibility Lists.